**usage.input_tokens as a cost diagnostic**

`usage.input_tokens` on a Claude Messages API response reports how many input tokens the request carried. Printing it after every response in Python shows where a tool-using agent spends its money:

```python
resp = client.messages.create(...)
print(resp.usage.input_tokens, "input tokens")
```

Compare an early request with a late one to see which part grew. In a Claude Academy demo recorded in September 2026 on claude-sonnet-5, a classic loop (one tool call per response) carried 606 input tokens on request 1. Request 37, which added 36 earlier tool results, carried 47,905. Newer models may give different results.